The build for a Go service that moderates comments on a cycling forum fails twice after its developer upgrades the Claude client library. The build image carries an older Go toolchain, and a small helper refers to constants that no longer resolve.

Both failures come from the Anthropic Go SDK release for API version `2026-10-21`. It requires Go 1.25 or later, so the build image and developer machines need at least that version.

The release also removes two identifiers:

- `vertex.DefaultVersion`
- `bedrock.DefaultVersion`

Any code that mentions either one, including tests and helpers, has to drop the reference. A search of the repository for `DefaultVersion` finds the lines to change, and the toolchain upgrade handles the other failure.